Describing a room that is already visible in an avatar photo can change it. According to the QuickDesign skill in anthropics/claude-plugins-community, `nano-banana-2` treats "cream walls, plant in corner, framed art on the wall, soft natural daylight" as a new scene to paint, re-paints what was already there, and drift builds up. So when a segment shares the avatar's setting, the prompt should leave those scene words out. QuickDesign calls this the setting-lock principle.